**Fixing a 400 error on the model ID in a Bedrock session**

Amazon Bedrock refuses three kinds of model value with a 400 error when you create a Claude Managed Agents session (beta): an inference profile ARN, a bare Claude name like `claude-sonnet-5-5`, and a prefix-less ID like `anthropic.claude-sonnet-5-5`. What it accepts is an inference profile ID such as `us.anthropic.claude-sonnet-5-5`, whose opening part (`us.`, `eu.` and `global.` are examples) sets where the model runs. Put it in the `model` field of the `agent_with_overrides` object, as a plain string or in the object form shown here:

```json
"model": {"id": "us.anthropic.claude-sonnet-5-5"}
```